**Q: Claude declined a request. Can I just swap the model name and resend the same payload?**

Possibly, but check two points first. On Claude Platform, a model that takes over a refused request is called a fallback model, and the Fallback models reference states which models can fill that role. Confirm that your chosen model is among them. That same reference covers what to change in the request when a fallback model takes over, so don't assume that the model name is the only edit needed. Pick an eligible model, apply the listed request changes, and then send the request.